The `transcripts` IAM role is how Anthropic writes Transcripts under the `transcripts/` prefix of your bucket in Enterprise Frontier Safeguards (beta) customer-owned storage on Amazon S3. Besides writing, the role can list the versions of Transcripts and permanently delete them. Reading a Transcript is outside what it can do. On the KMS key that encrypts your bucket, the role has two permissions: `kms:GenerateDataKey` and `kms:Decrypt`.